**Authenticating a request from a setup script**

Sometimes the script that prepares a Claude Code cloud environment before Claude begins has to call an API that requires a key. If that key is saved on the environment as a network secret, which Anthropic's agent proxy adds to requests for the hosts listed on it, the script's command needs a prefix to have it sent. Write `with-network-secrets` in front of the command:

```text
with-network-secrets <command>
```